**Q: What ends up in a Claude Code subagent's system prompt, and can I make it start out already knowing one of my skills?**

For any subagent that isn't a fork, the system prompt has two parts: the agent's own prompt and environment details that Claude Code appends. A custom subagent defines its own prompt in the markdown body of its definition or in the `prompt` field.

To preload a skill, name it in the subagent's `skills` field. The full content of each named skill then becomes part of the subagent's initial context. Skills you already invoked in the main conversation aren't visible to it, and built-in agents don't preload skills.